Learning that a project's tags changed and learning what they now say are two different lookups in Anthropic's Compliance API for Claude Enterprise. Current values come from the `tags` object of Get project details. The fact of a change can't be inferred from `updated_at`, which a tag edit might leave as it was. That signal lives in the Activity Feed, where an entry names only the IDs of the changed tag keys, with no key text and no values. The activity is called `claude_project_tags_updated`.